**The savings were smaller on real tickets**

After copying a cheaper configuration from Anthropic's cost-optimization results, the developer of an elevator-repair dispatch tool sees a smaller saving and a different accuracy gap on his own tickets.

Anthropic warns that many of its benchmarks are public, so models might have met those tasks during training. Such exposure can lift scores and shift costs, and the effect can differ in size from one model or setting to another. The published comparisons are a guide, to be confirmed on a team's own tasks.

On Claude Platform, the Claude API skill can run that search in Claude Code. The developer runs this command in the directory that holds his evaluation of real tickets:

```text
/claude-api hillclimb
```

He holds out a split that the search never reads, and he repeats the baseline before the first change so that run-to-run noise is known.